The Claude for Government organization setup wizard does three things for an organization owner. It walks through the items that must be in place before the team can use Claude, taking them in order. It shows which of those items are already done. It also tells the owner when an item is waiting on someone else, which separates the work the owner can do from the work that depends on another party.